**The cleanup script left things behind**

Devon administers a shared Linux workstation and uses a script to clear Claude Code's stored data for retired repositories. One run ended with a list of items that weren't removed, and he is tempted to loop the script until the message goes away.

His script calls `claude purge`, which deletes the state Claude Code holds for a project, with `--yes` to skip the confirmation prompt:

```bash
claude purge ~/work/my-repo --yes
```

When this command prints `Couldn't delete`, the order of steps matters. Devon should go through every listed item and either fix the cause or follow the instructions printed for it. After that, he runs the same command again.

One exception adds work: if the failed purge ran on a version before v2.1.339, he must also delete by hand any listed paths inside `~/.claude/projects/`, `~/.claude/tasks/`, `~/.claude/debug/`, or `~/.claude/file-history/`.